`RTMS_STOP_REASON` is the Zoom RTMS enum of stop reasons. It runs from 0 `UNDEFINED` to 26, and the names after 0 begin with `STOP_BC_`. The RTMS data types reference in the Zoom plugin for Claude (anthropics/knowledge-work-plugins) includes these reasons tied to hosts, users, apps and the meeting itself:

```
1   STOP_BC_HOST_TRIGGERED
2   STOP_BC_USER_TRIGGERED
3   STOP_BC_USER_LEFT
4   STOP_BC_USER_EJECTED
5   STOP_BC_HOST_DISABLED_APP
6   STOP_BC_MEETING_ENDED
7   STOP_BC_STREAM_CANCELED
9   STOP_BC_ALL_APPS_DISABLED
20  STOP_BC_RECEIVER_REQUEST_CLOSE
23  STOP_BC_ADMIN_DISABLED_APP
```